Access to the standalone Claude Science desktop app ended on December 16, 2026 for a group of four plans, and the Team plan was one of them, alongside Pro, Max and Ultra. Being an organization didn't by itself mean the later January 8, 2027 cutoff: that date belonged to Enterprise plans, so Team organizations fell under the December one.